The N in `budgetTokens(N)` is the number of tokens allotted for thinking when the Claude API Java SDK calls a Claude model older than 4.6. Two limits bound it: the minimum is 1024, and it must be less than `maxTokens` on the same request, so equal values do not qualify. These builder calls satisfy both limits:

```java
.maxTokens(16000L)
.thinking(ThinkingConfigEnabled.builder().budgetTokens(4096).build())
```

The setting is deprecated on Opus 4.6 and Sonnet 4.6, and Fable / Mythos 5/5.1/5.2, Opus 4.7+ and Sonnet 5+ reject it with a 400.